**Questions and answers: connected tools in Claude for Financial Advisors**

*What is Claude for Financial Advisors, and where does its data come from?*
It is a plugin on the Claude marketplace that offers financial advisors ready-to-run workflows in Claude Cowork. Third-party connectors link those workflows to the tools a firm already uses, and the data drawn from them is live.

*Does an advisor need documents before starting on a new prospect?*
No. The prospect-intake skill starts an intake with or without the prospect's files. Its first step searches the connected tools, so a request that only names the prospect and has nothing attached is treated as a normal starting point.

*What happens when a skill needs several systems read at once?*
The skill dispatches the source-extract component once per source, for instance for email, CRM and portfolio. Each dispatch pulls one system's data for one household that has already been identified and hands it back as a filled field schema.

*Which platforms supply alternative-investment data?*
The alts-brief skill pulls the alts book from iCapital, Addepar and CAIS. It uses that book to prepare a meeting-ready brief ahead of a review for a client, household, IRA, trust, or named account.

*Can the plugin draw on published research?*
Yes. The research-read component searches one connected research platform, an asset manager's published research such as Capital Group's, for topics that a skill passes to it. It returns the findings for each topic as finished entries.